**What the TRES Report Advisor skill does**

The TRES Finance plugin for Claude Code covers blockchain accounting workflows, ledger management and transaction analysis. One of its skills, `tres-report-advisor`, matches a user's question to the right TRES Finance report. It is written to trigger when someone asks which report to use, which report holds certain data, or how to get information out of TRES, and when someone compares two reports. A goal stated with no report name, such as "month-end close", "auditor needs proof", "tax filing" or "reconciliation", also triggers it.

The skill's instructions start from the goal behind the words. Intent should usually be inferred from context, with a single clarifying question reserved for genuine ambiguity. An answer names one primary report, explains the fit, and points to the Excel tabs and columns that matter. Alternatives belong only where they add real value. The answer also gives the API type, the identifier that lets a person or an automation generate the report programmatically, plus any filters or date parameters that matter. The target length is 3-6 sentences. Full details of the 18 TRES reports are kept in `references/report-catalog.md`.

A request for transaction-level data shows why the goal matters, because four reports qualify:

- **Transaction Ledger** (`BASIC_RAW_TRANSACTIONS`) is the basic list of sender, receiver, amount and chain.
- **Realized Gains & Losses** (`EXTENDED_RAW_TRANSACTIONS`) adds cost basis and realized gains to the transactions.
- **Cost Breakdown** (`COST_BREAKDOWN_RAW_TRANSACTIONS`) adds a per-lot breakdown of COGS (cost of goods sold).
- **Rollup Breakdown** (`ROLLUP_BREAKDOWN`) lists the individual transactions behind a rollup, or aggregated, entry.